Will the run actually end when the number is hit? On Claude Platform the answer depends on which control holds the number. If spending on a Managed Agents session must stop at a fixed dollar amount, use a session budget, which is enforced as a hard stop. If the number is a token target shown to the model so that it paces itself, it guides the model without stopping it, and a developer should measure on real tasks whether the model keeps to it. That advisory control is the Claude API's task budget (beta, streaming required, not on all current models).